**Q: Can Bluesky Posts Skills by Automations.app post to my Bluesky account for me?**

No. Bluesky Posts Skills by Automations.app, a plugin in the Claude marketplace, does not post and has no live integration with Bluesky. It consists of fifteen instruction-only writing workflows, which means that each one supplies instructions rather than a connection to the service. The workflows cover six areas of work on Bluesky content: drafting, accessibility, threads, editorial planning, public evidence and review. You can use the plugin to prepare a draft, plan a thread or review a post, but publishing to Bluesky happens outside it.